**Q: What is Binti, exactly? I keep seeing the name come up next to Claude.**

Binti is a small North American technology company that works in child welfare. It helps child welfare agencies modernize how they support children and families, with the stated aim that every child can have a family. Its partners are state, county and private child welfare agencies, and it works with them to streamline complex child welfare processes. The name appears next to Claude because Binti integrated Anthropic's Claude into its platform, and Anthropic published a customer case study about that work titled "Binti modernizes child welfare systems with Claude."